The `count_tokens` endpoint of the Claude API, reached at `POST /v1/messages/count_tokens`, returns an accurate token count for input measured against a Claude model. A request names a model and supplies messages, and the response reports how many input tokens those messages contain. The Anthropic Python SDK exposes the endpoint as `client.messages.count_tokens`, and the TypeScript SDK exposes it as `client.messages.countTokens`.